# Worked Example: Raising Agent Identity to the Enterprise Tier

Consider a hypothetical company whose engineering teams have grown large and now run several agentic deployments. A single compromised agent would cause meaningful business damage. Its agents carry plain name labels and reach an internal database with a shared service-account password. How does Anthropic's guide "Zero Trust for AI Agents" apply?

**Target tier.** The guide has three capability tiers: Foundation, Enterprise and Advanced. Larger teams, multiple deployments and meaningful impact from one compromise are the conditions that Enterprise addresses by adding depth to the Foundation controls. Anthropic names it the target maturity level for organizations at any significant scale, so the company aims there.

**The shared password.** This credential falls short even of Foundation. According to the guide, an attacker with model-assisted code analysis will find shared service-account passwords and static API keys early. The company first moves its agents to the baseline: short-lived, narrowly scoped tokens issued by an identity provider.

**The name labels.** Unique identifiers without cryptographic backing amount to labeling. Foundation now requires them to be cryptographically rooted so that forgery is hard, and cryptographic identity is what enables non-repudiation, the ability to tie an action to an identity that cannot credibly deny it.

**The Enterprise step.** The company issues an X.509 certificate to each agent, requires agents to present certificates for all service connections, and sets up lifecycle management that includes rotation and revocation.

**A further consideration.** If one of the production systems is reachable from the internet, hardware-backed identity makes protection stronger still, and Anthropic increasingly recommends it as the target state for such systems.